**Browser tool config objects**

`BetaBrowserCloseTabConfig`, `BetaBrowserDoubleClickConfig` and `BetaBrowserFileUploadConfig` are objects in the beta Messages API of the Claude platform. Each one holds the config overrides for a single browser tool:

- `BetaBrowserCloseTabConfig` covers `close_tab`.
- `BetaBrowserDoubleClickConfig` covers `double_click`.
- `BetaBrowserFileUploadConfig` covers `file_upload`.

They are distinct from the tools' input types, such as `BetaBrowserCloseTabInput`.